"Standard data retention (30-day retention)", once turned on for a Claude Console Workspace in a zero data retention organization, applies to new requests right away. In rare cases the change can take up to an hour. It isn't retroactive: only Claude API requests sent after retention is turned on fall under it.